**Briefing: two companies that built their own tools on Claude**

*Subject.* Sanofi and Manifold both describe, in statements on Anthropic's Claude for Life Science Teams page, tools that they run or build with Claude. The claims below are the companies' own.

*Sanofi's Concierge.* Concierge is Sanofi's internal assistant, and Sanofi says it is powered by Claude. By Sanofi's count, roughly 60,000 employees use it every day, spanning every business unit from R&D to HR to engineering. The company calls Claude "the connective tissue across Sanofi." It adds that Claude's models have consistently proven to be the best for its highest-value work and that adoption "has grown faster than anything we've ever deployed."

*A second Sanofi statement.* In a separate quotation, Sanofi says Claude, paired with internal knowledge libraries, has become integral to its AI-driven transformation. This statement gives a proportion instead of a head count: the majority of Sanofi employees use Claude daily within the Concierge app. Sanofi reports significant efficiency gains across the value chain from optimizing its processes.

*Manifold's agents.* Manifold, whose stated mission is to power faster, leaner life sciences, describes a more specialized use. Building with Claude, it says, has enabled it to develop AI agents that translate questions "in the semantic space of scientists to execution in the technical space of specialized datasets and tools."

*How they differ.* Sanofi's statements concern one assistant deployed across a whole enterprise. Manifold's concerns agents that turn a scientist's question into work carried out on specialized datasets and tools.